**Q: Will launching Claude Tag message everyone in our Slack? I don't want a surprise bill for hundreds of welcome notes.**

By default it does message them, but those messages don't count toward your usage. The Claude Tag launch step has a **Let members know they can now tag Claude** toggle that starts switched on. With it on, Claude sends each member of the workspace a direct message after launch to help them get started. Turn the toggle off if you'd rather skip the DMs.

Slack Enterprise Grid is the exception. If you paired a whole Grid, the launch step doesn't display the toggle, launching sends no DMs, and the Claude Tag admin page has no row for them.